# Design note: names and values to verify in a shared Claude Code configuration

A team that shares Claude Code settings benefits from a short list of exact spellings. The items below are cases where a plausible guess is wrong and Claude Code responds with a warning.

**File permission rules use `Edit` and `Read`.** Permission rules take the form `Tool(content)`, and it is tempting to put a path after any file tool. Two such combinations never match, and each triggers a configuration warning.

| Never matches | Write this |
| :- | :- |
| `Write(<path>)` | `Edit(<path>)` |
| `Glob(<path>)` | `Read(<path>)` |

**Two settings accept only listed strings.**

| Setting | Allowed values |
| :- | :- |
| `teammateMode` | `"auto"`, `"tmux"`, `"iterm2"`, `"in-process"` |
| `crossSessionInbound` | `"accept"`, `"hold"`, `"refuse"` |

An unlisted `teammateMode` value brings the message `"teammateMode" must be one of "auto", "tmux", "iterm2", "in-process"`. An unlisted `crossSessionInbound` value likewise produces a configuration warning that names its three choices.

**Model names fall into two cases.** If someone mistypes a model name, Claude Code proposes a fix: `Claude Code doesn't recognize the model "<model>". Did you mean "<suggestion>"?`. If the name is a deliberate gateway or custom model ID that Claude Code doesn't know, it falls back on an assumed context window and reports the size: `Claude Code doesn't recognize the model "<model>", so it assumes a context window of <N> tokens`. The first case needs a spelling correction. In the second, the team should check the assumed token count against the model that the ID refers to.